Any answer given during setup of Anthropic's privacy-legal plugin, from claude-for-legal, can be changed later. A user can say "update my playbook to prefer X" or "change my escalation threshold to Y" and the relevant skill records it. The commands below re-check connected integrations, re-interview a single part, and repeat the whole interview, in that order. For a quick change, the user can edit the practice profile itself, a plain text file at `~/.claude/plugins/config/claude-for-legal/privacy-legal/CLAUDE.md`.

```
/privacy-legal:cold-start-interview --check-integrations
/privacy-legal:cold-start-interview --redo <section>
/privacy-legal:cold-start-interview --redo
```